The timeline in an investigation memo follows when events happened, regardless of when they were entered in the log. Log entries are therefore ordered by `date_of_event` instead of `date_logged`, and the chronology is generated automatically as Date | Summary | Source (Entry ID). A second attachment summarizes the reviewed documents in a table built from `documents-reviewed.yaml`. The timeline is Appendix A and the document table is Appendix B of the memo produced by the internal-investigation skill in Anthropic's employment-legal plugin, from the claude-for-legal GitHub repository.